**`.github/workflows/publish-mcp.yml`**

`.github/workflows/publish-mcp.yml` is the GitHub Actions workflow file that automates publishing a Model Context Protocol (MCP) server to the MCP Registry, which is currently in preview. It is created inside the server's project directory. Creating this file is the first step of the automation, and the example version begins like this:

```yaml
name: Publish to MCP Registry

on:
  push:
    tags: ["v*"]
```